Diego manages releases for a mobile app and guards the team's long-lived branches closely. He wants to know whether a coding assistant called in on one pull request could write commits to some unrelated branch.

By default, Claude Code Action limits Claude to pushing to the branch it was set up on. Which branch that is depends on the trigger: for an issue or a closed pull request it is a new branch, and for an open pull request it is that pull request's own branch. The action's documentation lists pushing to other branches among the things Claude cannot do. Under the default, a request made on one open pull request results in commits on that pull request's branch only. Pull requests from forks are handled separately and require `allow_fork_prs` set to `true`.